**When `grep` returns only a fragment of an item**

Searching indented JSON with `grep` yields the one line that matched, not the object around it. A piped list command in the Claude API's `ant` CLI prints indented JSON by default, so a script hits this quickly. The fix is a format that writes every item as one line of JSON, which also lets `head` cut between complete items. `ant` fetches the pages of the list on its own, and the format to request is `--format jsonl`.

```bash
ant models list --format jsonl | grep claude-opus-5-6
```